When the museum website update goes wrong, Gwen, a freelance developer, sees only a vague failure at the very end of her Claude Code slash command. She has no idea what broke, what to do next or how to reverse it.

Five error handling best practices for slash-command workflows cover each of those gaps. They come from advanced-workflows.md, part of the command-development skill in the plugin-dev plugin (anthropics/claude-plugins-official):

1. **Fail fast**: detect errors early.
2. **Clear messages**: explain what went wrong.
3. **Recovery options**: provide clear next steps.
4. **State preservation**: keep state for recovery.
5. **Rollback capability**: support undoing changes.

Gwen moves her checks to the start of the command and makes each error say what failed. She lists the next steps after a failure, keeps the workflow's state so that she can recover, and adds a way to undo the changes.